Copying a model's limits into a constants file by hand is one way for software to know them, and asking Claude Platform in code is another. A service built on the legacy Claude Sonnet 5 might take the second route when it starts up, looking up what the model can do and where its limits lie. The interface that supports this programmatic query of limits and capabilities is the Models API.